Salesforce and Pipedrive are the two alternatives that Anthropic's Customer Support plugin (in the knowledge-work-plugins GitHub repository) names for teams whose CRM is not HubSpot. The server that comes included with the plugin for this purpose is HubSpot's. In the connector table of the plugin's `CONNECTORS.md`, these three products share the row for the CRM category, whose placeholder in plugin files is `~~CRM`, a token standing for the CRM that the user connects.